Archie is the Claude-powered agent of OffDeal, an AI-native investment bank, and it is built on the Claude Agent SDK. In Anthropic's case study of the firm, Ori Eldarov, OffDeal's CEO and founder, described the agent's role: "Effectively, Archie is your deal team." He added: "You basically get the hive mind of the firm available to you."